An engineer at a furniture manufacturer prototypes an assembly-instruction translator. Her company's Claude Team plan sends its pooled monthly API credits to their Claude Console organization, and she treats that pool as a hard ceiling: when it is empty, she assumes, the translator simply stops.

Her organization, however, is invoiced through Anthropic sales. For such an organization, Claude API usage beyond the credits included with a Max, Ultra, or Team plan is billed as usual. The stop-until-next-month behavior describes other organizations that have no credits left.

To cap the prototype's spending, she gives the project its own workspace and sets that workspace's spend limit. All usage of covered products in the linked organization draws from one credit balance, so other projects there also use up the pool.